**Q: We keep our books in Xero. I assume the report builder in Anthropic's small-business plugin is really built for QuickBooks and treats everything else as second class?**

That assumption is mistaken. The report-builder skill treats the accounting ledger as the spine of most small-business reports, and whichever ledger is connected supplies the numbers: MYOB, NetSuite, QuickBooks, Xero or Zoho Books. The skill's data sources reference calls these five peers. Its metric families are written against QuickBooks report names, but separate entries for NetSuite, Xero, MYOB and Zoho Books say where each family comes from in those systems. A Xero business gets its figures from Xero. Whichever ledger is used, amounts carry the business's currency code.